Every question to a ski resort's guest assistant pulls in one enormous instruction file covering lift tickets, rentals and lessons, even when the guest only asks about boot sizes.

Agent Skills on Claude Platform address this with progressive disclosure, in which Claude reads extra files only as needed. The Skill's main file, `SKILL.md`, acts as an overview that points to detailed materials, much like the table of contents in an onboarding guide. Brevity matters because, once `SKILL.md` is loaded, each of its tokens competes with conversation history and other context.

The developer trims the body to a short overview plus pointers:

```markdown
# Guest services

**Tickets**: See [TICKETS.md](TICKETS.md) for pass types
**Rentals**: See [RENTALS.md](RENTALS.md) for equipment sizing
**Lessons**: See [LESSONS.md](LESSONS.md) for schedules
```

A boot-size question now needs only the overview and `RENTALS.md`.